A developer on a podcast-transcript search tool liked how a boxed response looked on screen, copied the command into a script, and then watched the JSON parser reject it. The cause is the output format. In the `ant` CLI for the Claude API, `--format pretty` draws a box around the response for people to read, and what it prints isn't JSON.

The `--format` flag accepts seven values: `auto`, `json`, `jsonl`, `yaml`, `pretty`, `raw`, and `explore`. Of these, `auto` and `json` print indented JSON, so either one suits the parser.

```bash
# For reading
ant models retrieve --model-id claude-opus-5-6 --format pretty

# For the script
ant models retrieve --model-id claude-opus-5-6 --format json
```

Switching the script to the second command gives the parser valid input.